Players consult a board-game rules helper throughout an evening, and its developer wants one test that decides whether a question can travel alone or needs the whole transcript. With message threads (beta, Claude Messages API), the short form is a continue request. Hand-written Python attempts it only when two things are true: threading is still on for this conversation, and the id of the latest response is stored.

```python
if threaded and previous_id is not None:
    reply = client.beta.messages.create(
        model="claude-opus-5-6", max_tokens=16000,
        cache_control={"type": "ephemeral"},
        messages=new_messages,
        thread={"type": "continue", "previous_message_id": previous_id},
        betas=["message-threads-2026-08-12"],
    )
```

`previous_id` is `None` on the first turn, so that turn skips the block. `threaded` turns false once the conversation can't use a thread. The request carries only messages added since the previous response. It omits `system` and `tools`, because sending either on a continue, even as `null`, returns a 400.